**Q: I'm writing a parser for the JSON that the Claude API sends after I update a federation rule. Which top-level keys should I plan for?**

The example 200 response of Update Federation Rule (`POST /v1/organizations/federation_rules/{federation_rule_id}`) is a `FederationRule` object, the rule that binds an external OIDC identity to Anthropic. It shows twenty top-level fields, grouped here by subject:

- Identity: `id`, `type`, `name`, `description`
- Issuer: `issuer_id`, `issuer_name`
- Matching and target: `match`, `target`, `attributes`
- Minted tokens: `oauth_scope`, `token_lifetime_seconds`
- Workspaces: `applies_to_all_workspaces`, `workspace_id`, `workspace_ids`
- Lifecycle: `created_at`, `created_by_actor_id`, `updated_at`, `updated_by_actor_id`, `archived_at`, `archived_by_actor_id`

Although `attributes` appears in the response, setting it is not yet supported. An update request with any non-empty `attributes` value is rejected with 400.